**`"error"` mode covers edits only**

`"error"`, one of the two values of `prefix_mismatch_behavior` on the Claude API, makes edits to the conversation history loud. Its reach ends there. A model switch stays quiet, because the model check (can the current model read a replayed `thinking` block?) offers no error setting. As of 2026-09-03, the API drops a block that the current model cannot read and does not reject the request.